Last year a middle school teacher marked a whole set of quizzes wrong because choice B on his key was choice C on the handout. Now, using Claude to build a short math check, he asks whether the two versions will line up.

The `k12-check-for-understanding` skill in Anthropic's anthropics/k12-teacher-skills repository produces a student file and a teacher file for every check, and it requires the item text to be identical across them. That means the same prompts, the same choices and the same order, with figures included.

The method it gives Claude is to write the item text once and reuse it in both files. The skill's stated reason is that this "is what makes the handout safe to hand over unredacted." The teacher's choice B is therefore meant to be the students' choice B, word for word.